# Code review: OpenTelemetry setup for a Go program using the Anthropic SDK

A pull request adds console tracing of Claude API calls made with the Anthropic Go SDK, plus a second client for a health check that the author does not want traced. The submitted code:

```go
client := anthropic.NewClient()
message, err := client.Messages.New(ctx, params)

exporter, err := stdouttrace.New(stdouttrace.WithPrettyPrint())
if err != nil {
    panic(err)
}
provider := sdktrace.NewTracerProvider(sdktrace.WithSyncer(exporter))
otel.SetTracerProvider(provider)

quietClient := anthropic.NewClient()
```

**Comment 1.** The tracer provider, which produces the spans, is registered after the `Messages.New` call. Registration belongs before the first call that should be traced, so move the setup to the top.

**Comment 2.** Add `defer provider.Shutdown(ctx)` once the provider exists, and register the `propagation.TraceContext{}` propagator, since OpenTelemetry for Go has no default one.

**Comment 3.** `quietClient` is built the same way as `client`. To turn OpenTelemetry off for it, pass `option.WithoutOpenTelemetry()`.

The revised version:

```go
exporter, err := stdouttrace.New(stdouttrace.WithPrettyPrint())
if err != nil {
    panic(err)
}
provider := sdktrace.NewTracerProvider(sdktrace.WithSyncer(exporter))
defer provider.Shutdown(ctx)
otel.SetTracerProvider(provider)
otel.SetTextMapPropagator(propagation.TraceContext{})

client := anthropic.NewClient()
quietClient := anthropic.NewClient(option.WithoutOpenTelemetry())

message, err := client.Messages.New(ctx, params)
```

**Comment 4.** Confirm the import block. `otel` comes from `go.opentelemetry.io/otel`, `stdouttrace` from `go.opentelemetry.io/otel/exporters/stdout/stdouttrace`, and `propagation` from `go.opentelemetry.io/otel/propagation`. The name `sdktrace` is an alias, written `sdktrace "go.opentelemetry.io/otel/sdk/trace"`.